# Text Chat in the Zoom Video SDK for Web

Anthropic's knowledge-work-plugins repository on GitHub contains a partner-built Zoom plugin for Claude, which helps plan, build and debug Zoom integrations. Among the files of its video-sdk skill is `skills/video-sdk/web/examples/chat.md`, a guide to implementing chat in the Zoom Video SDK for Web. This passage covers the text-messaging part of that guide.

Chat work involves two objects. The first is `client`, the main SDK client. The second is the chat client, which the app obtains from the main client after joining the session:

```javascript
const chatClient = client.getChatClient();
```

Outgoing messages go through the chat client. `sendToAll` addresses all participants, and `send` delivers a private message to one user identified by ID. To learn who can be messaged, the app calls `getReceivers()`, whose entries carry `displayName` and `userId`.

```javascript
await chatClient.sendToAll('Hello everyone!');

const userId = 12345;
await chatClient.send('Hello!', userId);

const receivers = chatClient.getReceivers();
receivers.forEach(user => {
  console.log(user.displayName, user.userId);
});
```

Incoming messages arrive as the `chat-on-message` event, and the listener is registered on the main client. Its payload holds `id`, `message` (the text), `sender` (`{ userId, name, avatar }`), `receiver` (either `{ userId, name }` or `'everyone'`), `timestamp` (a Unix timestamp) and `isPrivate`, a boolean marking a private message.

```javascript
client.on('chat-on-message', (payload) => {
  const { message, sender, isPrivate } = payload;
  console.log(`[${sender.name}]: ${message}`);
  if (isPrivate) {
    console.log('(Private message)');
  }
});
```

For the chat history of the current session, the app calls `chatClient.getHistory()`. Each returned message exposes `sender.name` and `message`, so a history entry can be printed much like a live one.